**"Start fresh" with a Google Play subscription to Claude**

"Start fresh" is the choice that lets a member of a Claude Team or Enterprise organization permanently close their personal account without moving any work. When the personal account's paid plan was bought through Google Play, Anthropic asks Google Play to cancel it and to refund the unused time. Check Google Play afterward, and cancel there if the plan is still active. This differs from a plan bought directly from Anthropic, which is canceled for you.